A university research office has closed a grant program, and its systems analyst wants to clear out the groups that were set up for it in Claude Enterprise. To remove an RBAC Group through the Claude API, she calls the beta Delete RBAC Group endpoint with the group's ID:

```
DELETE /v1/organizations/rbac_groups/{rbac_group_id}
```

One of the leftover groups was provisioned by the university's identity provider, which gives it source type `"scim"`. That group is subject to a condition: groups with source type `"scim"` cannot be deleted via the API while a directory is connected. As long as the university's directory remains connected, her cleanup script has to leave that group out and delete only the groups the restriction does not cover.